After adding a rule about which paths on the git server may be written to, release engineer Kwame finds that the sandboxed process can no longer reach that server at all. The cause lies in how Anthropic's Sandbox Runtime (srt) enforces network request rules: it has to read the requests.

A host whose requests a rule has to read is refused unless two things hold. First, `tlsTerminate`, the experimental option that terminates HTTPS in-process so srt can see decrypted requests, must have been set when the proxy started. Second, `excludeDomains`, the list of hosts that are not terminated, must leave the host out. Kwame should start the proxy with `"tlsTerminate": {}` under `network` and check his exclusions.

Switching to SSH does not sidestep the rule. A tunnel to that host that hides the requests, such as SSH or SOCKS, is asked about, or refused where a deny rule names the host.